To set the default folder on the remote machine for a command-based SSH connection in Claude Desktop, give a path beginning with `/` or `~/`, or `~` alone, in `startDirectory`. To pick a private key, put its path in `sshIdentityFile`; leaving that field out means your SSH configuration or SSH agent is used. The label shown in the environment selector, a single line of at most 200 characters, is `name`. All three belong to an entry in `sshHostCommands`, where `acme-dev create` is a stand-in for your own tool:

```json
{
  "sshHostCommands": [
    {
      "id": "devbox",
      "name": "Dev box",
      "command": "acme-dev create",
      "sshIdentityFile": "~/.ssh/id_ed25519",
      "startDirectory": "~"
    }
  ]
}
```